A freelance web designer on a Mac lets a script she downloaded tidy her project folder. She would like it to see that folder but nothing else in her home area.

Anthropic Sandbox Runtime (srt) handles reads with a deny-then-allow model. Reading is allowed everywhere by default, so an empty `denyRead: []` means full read access. She can deny a broad region and then re-allow specific paths inside it, because `allowRead` takes precedence over `denyRead`. In the `filesystem` part of `~/.srt-settings.json`, this pair blocks all of `/Users` except the workspace:

```json
"denyRead": ["/Users"],
"allowRead": ["."]
```

If she only wanted her SSH keys out of reach, `denyRead: ["~/.ssh"]` would block access to them and leave everything else readable.